**Q: I'm building my first coding agent on Claude Opus 4.7. It calls tools over and over and searches our knowledge base. How hard should I tell the model to work?**

The control you want is the effort parameter, which governs how many tokens the model spends, and the level to begin with is `xhigh`. On Claude Opus 4.7 it's the recommended starting point for coding and agentic work, and also for exploratory tasks: repeated tool calling, detailed web search and knowledge-base search. Your agent matches on several counts.

Plan for a bigger bill, since token usage at `xhigh` is meaningfully higher than at `high`. The API default for this model is `high`, so you have to request `xhigh` yourself. In the Python SDK, pass this argument to `client.messages.create`:

```python
output_config={"effort": "xhigh"}
```